Jonas writes internal documentation and opens every Claude Code session by pasting the same paragraph that describes the role he wants Claude to play. When he forgets, the first few answers miss the mark.

A custom agent can carry that paragraph as a custom system prompt for the main conversation. Jonas defines the agent as a `.md` file in `.claude/agents`, then launches Claude Code with the agent's name:

```
claude --agent <name>
```

The flag is also written with an equals sign:

```
claude --agent=<name>
```

There is a second route that does not involve the command line. Adding `"agent"` to `settings.json` sets the default agent for the main conversation. Since Jonas wants the same role in every session and tends to forget things, the setting suits him, while the flag names the agent at the moment he starts Claude Code.